**Signeasy plugin in Claude: read-only, right? It reports status and nothing more?**

That belief is mistaken. The Signeasy listing in the Claude marketplace describes the plugin mainly in terms of tracking status, activity and signers, but its tool list includes three tools for signature requests themselves:

```
signeasy_create_signature_request
signeasy_create_signature_request_preview
signeasy_cancel_request
```

Going by their names, the first is for creating a signature request, the second for a preview of one, and the third for cancelling a request. The plugin's tool set therefore reaches beyond looking things up.